A Claude Desktop profile that sets only app-behavior keys leaves the connection in the local configuration, which a user can edit. If a user names a server there to run sessions, Claude Desktop refuses that server and can't start a session. Most app-behavior keys then stop applying, including the update, restart and re-check timing keys and the network proxy keys, while `disableAutoUpdates`, `updateViaUpdatesHost` and `releaseChannel` still apply. An administrator prevents this by setting the connection in the profile, or by setting `deploymentMode` to `1p` on a device that only signs in to claude.ai.